Claude's Memory feature works across both chat and Cowork in the cloud, according to an entry in the Claude changelog. The entry's title makes two points: memory now spans chat and Cowork, and the user decides what is in it. Chat is where a person holds a conversation with Claude, and Cowork is where they move on to a task.